**Self-hosted runner question: if the server turns away an on-demand runner because the session already ended, it now exits 0 rather than 1. Have I got that right?**

You have. Claude Code 2.1.321 changed the self-hosted runner so that an on-demand runner the server refuses because it is not needed exits with code 0 instead of 1. The changelog gives three cases for "not needed": the session ended, the session was paused, or the work order was superseded. The new exit code is tied to that reason for refusal.